Every Friday a warehouse supervisor asks Claude to turn his notes into a shift report, and every Friday he reshapes the paragraphs by hand into the layout his manager expects. The content is right, but the presentation isn't. Claude has understood what he wants without knowing how he wants it presented.

The remedy for a format miss is to show, not just tell, and there are two ways to do it. He can give Claude an example of the format, such as last week's finished report, alongside the new notes. Or he can describe the structure explicitly in the prompt: "Use bullet points with bold headers for each section." Either way, Claude gets the layout as part of the request instead of having to infer it.